**Q: I've built webhook receivers for years. For Zoom, I assume checking the signature header alone isn't enough and I should look at the timestamp too. Correct?**

Correct. The Zoom plugin's webhooks troubleshooting guide, in Anthropic's knowledge-work-plugins repository, tells handlers to validate both of these headers:

```
x-zm-signature
x-zm-request-timestamp
```

It also says to reject stale timestamps. That step serves as replay protection, meaning it guards against an old request being sent again and accepted. The guide lists this advice among its fixes for signature verification failures, next to verifying against the exact raw request body bytes captured before JSON parsing.